Teammates at a game studio tell Dele that his Claude Code shortcut feels slow, and he wants numbers instead of impressions.

The testing guide for slash commands in the plugin-dev plugin's command-development skill (anthropics/claude-plugins-official) supplies a response-time script, `test-command-performance.sh`. It takes the command's name as its argument and loops over five runs:

```bash
COMMAND="$1"

for i in {1..5}; do
  echo "Run $i:"
  START=$(date +%s%N)

  # Invoke command (manual step - record time)
  echo "  Invoke: /$COMMAND"
  echo "  Start time: $START"
  echo "  (Record end time manually)"
  echo
done
```

The script records only each start time, using `date +%s%N`. It does not run the slash command, so Dele invokes it himself and notes the end time by hand. He then analyses the results for average response time and variance. The acceptable threshold that the script prints is under 3 seconds, and it applies to fast commands.